**A managed Mac opens the wrong sign-in page**

After an update, several analysts at a logistics firm launched Claude Desktop on their Macs and landed on the claude.ai sign-in page instead of the company's own connection. The firm runs a third-party deployment, and its administrator, Odette, had set that connection for each user account.

The cause was a change in v6.6395.0 (2026-11-17). For third-party deployments, the `.mobileconfig` export in Setup became a machine (computer-level) profile. On a Mac that has a machine profile, Claude began ignoring a user-level profile. A connection set only at user level stops working, and Claude usually opens the claude.ai sign-in page.

Odette's fix is to put the connection in the machine profile. For Macs that haven't updated yet, she should move it there first, so the connection is already in the profile that Claude reads.